**Q: We run Managed Agents from Java on SDK 2.46.0. What do we gain by going up one version? I'm mostly after paging in reverse and tighter control over vault credentials.**

Both are in the next release. Version 2.47.0 of the Anthropic Java SDK, released on 2026-06-30, added support for five Managed Agents features:

- event delta streaming
- agent overrides
- reverse pagination
- vault credential injection scoping
- agent and deployment webhook events

Reverse pagination and vault credential injection scoping are the two that match your request. Versions 2.46.0 and 2.47.0 share a release date, so go by the version number: 2.46.0 added support for claude-sonnet-5, and these five features start at 2.47.0.